Resumable Messages, when turned on, shapes server-side fallback in two ways. Server-side fallback is the beta Claude Messages API feature that passes a refused request to a fallback model. First, the fallback model starts the interrupted text again from its beginning. Second, a request that resumes after `max_tokens` or after the server timeout gets no fallback, so no other model is tried on it.